The legacy Workbench in the Claude Console, at platform.claude.com/workbench, was announced for sunset on July 17, 2026, with access ending on August 17, 2026. Its saved prompts, variables, and evals are not supported in the updated version at platform.claude.com/playground. Users could export the data they wanted to keep from the banner and under Organizational Settings.